The noise bar, in an eval-driven cost-reduction search for a Claude-powered app, is a number that answers one question: how big must a delta be to be believed? A delta here is the difference between two measured results on the eval. The bar comes from repeat runs of the unchanged configuration, which show how much results move when nothing has been edited. It is set before round 1 of the search, so that every candidate prompt edit, effort cut or model swap is judged against a threshold that already exists.